**The threat model for a 45-line demo program looks thin. Which parts matter when I move to a real repo?**

On the small `canary.c` practice target, both threat-model turns of the Claude Cookbook vulnerability detection agent (April 2026, Claude Agent SDK) are thin, and the shape of the output is the point. Two parts deserve attention. The entry-points table is what you would partition across parallel find-agents, the agents that hunt for bugs, on a real repository. The open-questions list holds what the code alone can't answer. It is the handoff from the bootstrap turn, where Claude drafts from source, to the interview turn, where the application owner responds. Assessing a real repository requires authorization for that code.